**Traditional security tooling and AI agents: a contrast**

The chapter on current threats in Anthropic's guide "Zero Trust for AI Agents" says that agentic systems face a distinct threat landscape. The threats identified by OWASP include prompt injection, tool and resource hijacking, identity and access privilege abuses, memory and context poisoning, and supply chain risks. In two of these areas, the guide shows existing tooling fitting agents poorly.

**Identity.** Traditional identity systems were designed for human users. Agents often operate with elevated privileges or service accounts, which those systems struggle to accommodate, and exploitable gaps result. One example is unscoped privilege inheritance: a high-privilege manager agent delegates tasks without least-privilege scoping, and a worker agent that should have limited rights receives the manager's full access context.

**Supply chain.** Static software supply chains differ from agentic ecosystems, which often compose capabilities at runtime by loading external tools and agent personas dynamically. The attack surface grows beyond what traditional software composition analysis can handle. Frontier models, the guide adds, are very effective at recognizing the signatures of known, already-patched vulnerabilities in upstream components that remain unpatched.

Open source adds a further gap, since most software supply chains are mostly open source and most open-source projects have no service-level agreement. The guide therefore advises evaluating the security health of every dependency that agent infrastructure loads. It points to OpenSSF Scorecard, which runs in CI, helps identify unmaintained packages, and automatically scores each dependency on signals like branch protection, fuzzing coverage, signed releases and maintainer activity.

The chapter's closing argument is that chasing individual threats keeps defenders reactive, while Zero Trust principles provide a more durable foundation.